Halfway through a long contract-bidding run, a construction estimator's agent reaches the plumbing section, and the developer tries to hand it the saved notes on past plumbing jobs at that moment. The notes can't be added to a run that has already begun.

Those notes live in a Claude Managed Agents memory store (public beta), a collection of text documents that persists across sessions. Stores go in the session's `resources[]` array, alongside `file` and `github_repository` resources, but only at session create time. `sessions.resources.add()` does not accept `memory_store`. The fix is to decide which stores a run might need and list them when creating the session, shown here in Python:

```python
session = client.beta.sessions.create(
    agent=agent.id,
    environment_id=environment.id,
    resources=[
        {"type": "memory_store", "memory_store_id": plumbing_store.id},
    ],
)
```

Attaching a store is a session call, so it uses the `managed-agents-2026-04-01` beta header.